**The `client` and `async_client` fixtures**

`client` and `async_client` are the shared test fixtures of the Anthropic SDK for Python, defined in `tests/conftest.py` in the anthropic-sdk-python repository. According to the repository's CLAUDE.md, they point at `TEST_API_BASE_URL` and accept a strict-validation parameter. Contributors are told to use them in their tests. The guide allows one exception: a test may build its own client only when it needs specific client arguments.

```text
tests/conftest.py
  client
  async_client
```